The `/claim-chart` skill in Anthropic's claude-for-legal `litigation-legal` plugin tells Claude not to extrapolate. If the evidence for an element isn't there, the cell is marked `needs-evidence` or `gap`. The first of these states is used in patent charts and the second in civil charts, and in neither case is the cell filled with a guess.